`ListenerResult` is the TypeScript type that a listener's handler resolves to in the email-agent demo (anthropics/claude-agent-sdk-demos); a listener is a script that responds to an event such as `email_received`. In the demo's UI State and Components Specification, two of its fields are required: `executed`, a boolean, and `reason`, a string. A third field, `actions`, is optional and holds an array of strings that lists the email actions taken.

```typescript
interface ListenerResult {
  executed: boolean;
  reason: string;
  actions?: string[]; // Email actions taken
  components?: ComponentInstance[];
}
```